**Is Claude's fine-grained tool streaming still a beta on Anthropic's own API only? We deploy through cloud providers.**

That is no longer the case. Fine-grained tool streaming, which streams tool input without server-side JSON buffering when `eager_input_streaming` is `true` on a user-defined tool, has stable status on each of these platforms:

- Claude API
- Amazon Bedrock
- Amazon Bedrock (bedrock-runtime)
- Claude Platform on AWS
- Claude Models on Google Cloud (Anthropic managed)
- Claude Models on Google Cloud (Google managed)
- Microsoft Foundry

The feature is also eligible for zero data retention (ZDR), although restrictions apply to Covered Models. The per-tool field replaces the `fine-grained-tool-streaming-2025-05-14` beta header.